**Q: First time using Claude in Microsoft Foundry. I just add `speed: "fast"` to get fast mode for Claude Fable 5.2, same as elsewhere, right?**

Foundry works differently. There, fast mode for Claude Fable 5.2 has its own model ID: send your requests to a `claude-fable-5-2-fast` deployment and omit `speed`. It's supported for Foundry deployments hosted on Anthropic.

The setting you're thinking of does apply on Google Cloud. Claude Fable 5.2 takes `speed: "fast"` on Claude Models on Google Cloud (Anthropic managed) and on Claude Models on Google Cloud (Google managed), just as in Messages API requests on the Claude API. For the Google managed offering, Google Cloud sets the prices.